**Claude Opus 5.6 refused my request. Can another model take it, and which ones?**

You can retry on a different model, which is called a fallback. A refusal is the response with `stop_reason: "refusal"` that comes back when Claude Opus 5.6's safety classifiers decline a request. Three models are permitted as fallbacks for Claude Opus 5.6:

- `claude-opus-5-5`
- `claude-opus-5`
- `claude-opus-4-8`

There are two approaches to pick from. Server-side fallback is a beta feature on supported platforms that you configure in the request itself. Client-side fallback happens in your application, through the SDK middleware or a retry that you write.